**Sentiment scores delivered as tool input**

Sentiment analysis can come back from the Claude API as the arguments of a tool call. The developer declares `positive_score`, `negative_score` and `neutral_score` as required properties of type `"number"`, each described as ranging from 0.0 to 1.0, and Claude supplies the values. For a tweet about an incredible meal, `claude-haiku-5-5`, when forced to use the tool, produced:

```python
{'positive_score': 0.95, 'negative_score': 0.02, 'neutral_score': 0.03}
```

Those properties form the `input_schema` of `print_sentiment_scores`, the tool used in the Claude Cookbook notebook "Tool choice", published May 15, 2024.